**Five mistaken assumptions about locating things in images with Claude**

The figures below use the Claude API's standard tier, which covers every model other than Claude 4.7 and later and allows 1568 px on the long edge and 1568 visual tokens. A visual token is the unit of image cost, counted as `ceil(width / 28) * ceil(height / 28)`.

*"An oversized image is shrunk until its long side hits the maximum."* For most photos and screenshots the token cap decides the size, not the edge cap. A 1920x1080 screenshot scaled to the edge would be 1568x882, which costs 56 × 32 = 1792 tokens and is still too many. Claude works from 1456x819.

*"Both sides are under 1568, so nothing happens."* A 1075x1520 scan costs 39 × 55 = 2145 tokens, so it is reduced to 924x1307 despite its short sides.

*"Padding has to be accounted for."* Claude extends every image on the right and bottom to a multiple of 28, so 924x1307 is padded to 924x1316. The top-left origin is unaffected. Divide by 1307 when scaling y, never by 1316, and do not add the padding yourself.

*"A 0 to 1000 scale avoids all of this."* Claude does poorly with normalized coordinates. Ask for absolute pixel positions in the prompt, and if the application stores normalized values, calculate them in your own code afterward.

*"A PDF behaves like an image."* PDF pages are rasterized (converted to pixels) on the server at sizes you do not control, so positions Claude reports can't be reliably mapped back to the page. Render the pages to images yourself and send those.